**Mid-conversation tool changes and the fixed `tools` array**

Mid-conversation tool changes is a Claude API beta that lets an application add and remove tools between turns while the cached prefix survives. It exists because the `tools` array normally stays fixed for a conversation's lifetime. That array sits at the very front of the prompt prefix, so editing it invalidates the entire prompt cache. The beta needs the header `inline-tools-2026-09-15` or `mid-conversation-tool-changes-2026-07-01` and a supported model, such as Claude Opus 5.6; Claude Sonnet 5 is not supported.